PR Steward, the Claude Code feature that works on GitHub pull requests, posts three comments about the environment it runs in. For `your Claude organization hasn't picked where it runs yet`, an Owner selects an environment for PR Steward. For `it can't use the environment that your Claude organization picked for it`, an Owner selects another one. Both are followed by a `@claude steward` comment. For `Claude PR Steward couldn't start on this pull request because the setup script`, someone who can edit the environment fixes its setup script, and then you start PR Steward again.